A platform developer is writing a parser for agent session histories, and it crashes on records whose type begins with `span.` or `workflow_run.`. He needs the full list so his switch statement covers them.

For Managed Agents sessions in the Claude API (beta), five event types have the `span.` prefix:

- `span.model_request_start`, `span.model_request_end`
- `span.outcome_evaluation_start`, `span.outcome_evaluation_ongoing`, `span.outcome_evaluation_end`

Seven have the `workflow_run.` prefix:

- `workflow_run.created`, `workflow_run.error`
- `workflow_run.status_running`, `workflow_run.status_idle`, `workflow_run.status_ended`
- `workflow_run.phase_started`, `workflow_run.phase_ended`

The List Events endpoint returns all event types when `types[]` is omitted, which is how these reached his parser. To fetch only the model request pair for testing, he can send:

```
GET /v1/sessions/{session_id}/events?types[]=span.model_request_start&types[]=span.model_request_end
```